Where should traffic that carries protected health information (PHI) go? It belongs in a separate organization with HIPAA readiness turned on. That same setting makes the organization unable to get Enterprise Frontier Safeguards (EFS), the beta feature for workspaces on Claude Models on Google Cloud (Anthropic managed). Sending PHI to any workspace using EFS is off limits, since EFS falls outside your Business Associate Agreement (BAA) and isn't HIPAA-eligible.